"Prompt notes" is a part of the "Single loop plan" written on 2026-10-08 for the support-desk example in anthropics/single-agent-loop-kit. It records what the fold step will need from each agent's prompt, and it names four kinds of item: hard limits that belong in tools, persona to drop, instructions about other agents, and router rules that conflict. There is an entry for each of returns, account, orders, shipping, diagnostics, claims and the router.